While setting up an eval for a Claude-based warehouse scheduling assistant, a coding agent notices a file called `build-report.mjs` in the repo. Running it looks convenient, since the full report viewer has that name.

The claude-api skill's eval workflow forbids this. A report builder, the script that turns eval results into the report, runs only from the extracted skill directory, the "Base directory for this skill" shown when the skill loads. The agent never searches the project for `build-report.mjs`, never copies one in to run from, and never runs one found elsewhere.

The builder executes unattended every round under the user's standing approval. The skill directory sits outside the project, so a write there still goes through a permission prompt, whereas a write could land silently in the working directory. If the skill directory lacks the full builder, the agent runs `build-report-lite.mjs` from there.